**How do I cleanly separate what a person typed from what the platform injected into a remote session's `user` message?**

You can't do it with certainty. In any remote session returned by the Compliance API (Claude Enterprise), Anthropic's servers can add text for Claude to a `user` message. The transcript leaves some of that text out and doesn't always mark the rest, so untagged text isn't necessarily the person's.

Tagged text isn't necessarily Anthropic's. In Claude Tag and the new projects experience, some added text sits between `<system-note>` or `<session-context>` tags inside a `text` block, but a person can type those same tags into a message. A tool that skips tagged spans would then skip words the person wrote. When you scan or review a transcript, include the text between the tags.